**A request through our Claude apps gateway failed and the model provider's support wants a request ID. Where do I find one?**

Look up the request's `inference` audit event, one of the single-line JSON records the gateway writes to stderr. It shows which upstream served the request and the response status. It also includes any `upstream_request_id` or `upstream_cloud_request_id`, which are the values to quote to the upstream's support team.

If those fields never appear, check the Claude Code version on the gateway server. `upstream_request_id` needs v2.1.295 or later, and `upstream_cloud_request_id` needs v2.1.311 or later.